**Somebody tweaked a setting on one of our Slack channels in Claude Tag, then later took the channel out. What would I search for?**

Look in the Activity Feed for two event types. A setting change on a Slack channel or workspace is logged as `ccr_agent_updated`, and its removal is logged as `ccr_agent_deleted`. In these names, "agent" stands for the channel or workspace. Both events put the agent ID in `agent_id`, the same field that `ccr_agent_created` uses at setup, so filtering on that one value lines up the setup, the edit and the removal. The events are the same for changes in claude.ai and through the Claude Tag API (beta, Claude Enterprise organizations only).